**Feature branches and repo-less sessions at claude.ai/code**

*I thought Claude Code cloud sessions always began from the default branch of some repo. Can I start from my feature branch? Or with no repo at all?*

Both are possible at claude.ai/code. A cloud session is Claude Code running on cloud infrastructure, and you choose its starting point before you submit the task.

For a feature branch, choose the repository in the repository selector, then change the branch in the control that comes after that selector. Claude starts from that branch instead of the default.

For a session without a repository, open the repository selector and pick the option labeled **No repository** or **Start from scratch**.